Reading a forecast for a retailer, an investment committee member keeps asking where the growth and margin numbers came from, and the report offers only a short paragraph. The initiating-coverage skill in the equity-research plugin of Anthropic's anthropics/financial-services repository covers this in its quality checklist for initiation reports. It requires 2,000-3,000 words documenting all assumptions. That documentation has to include revenue growth assumptions by category and geography, margin assumptions with a bridge showing the drivers, working capital assumptions, and CapEx (capital expenditure) assumptions. Each assumption must carry a specific quantification. A report that met these items would let the committee member read the figure assumed for growth in each category and geography and see what drives the margins.